**Q: Do our members need Cowork turned on before they can ask Claude about their Outlook mail or SharePoint files?**

No. The Microsoft 365 connector in Claude for Government works in Chat in Claude Desktop, and it needs neither Cowork nor Advanced file analysis. Once an administrator has saved the **Microsoft 365** card on the Config page, a member selects **Connect** on the connector and signs in with their Microsoft work account. From then on they can use it in Chat. Because each member signs in individually, Claude reaches only content that the signed-in member can already open in Microsoft 365.